A failed CI run or a new review comment on a pull request can cause fresh plan usage in Claude Code Projects, the public beta feature where Claude runs tasks as threads. Either event wakes an idle thread tied to that pull request. The wake-ups happen because the thread is watching the pull request, and they end when you open the thread and ask it to stop watching.